**Q: Our MCP server gains a new tool next week. Can I ship its `configs` entry to the Claude API now, before the tool exists?**

You can. The MCP connector (beta) in the Messages API accepts names in an `mcp_toolset`'s `configs`, the per-tool overrides, even when the server has no such tool. The reason is that a server's tools can change.

```json
{"type": "mcp_toolset", "mcp_server_name": "google-calendar-mcp", "configs": {"archive_events": {"enabled": false}}}
```

That toolset is accepted whether or not `archive_events` exists yet. The same leniency means a misspelled tool name is accepted too, so check your spelling. Server references are treated strictly: `mcp_server_name` has to match a server defined in the request's `mcp_servers` array.